21 CFR 312.64(b) treats study endpoints that are serious adverse events, such as all-cause mortality, differently from other serious events. They must be reported in accordance with the protocol, unless there is evidence suggesting a causal relationship between the drug and the event. Death from anaphylaxis is the regulation's example of that exception, and in such a case the investigator must immediately report the event to the sponsor. The FDA clinical protocol template in Anthropic's clinical-trial-protocol skill quotes this provision.